A property manager already has tenant and maintenance records in Softr, the AI app builder. What she lacks is a front door: tenants should log in and see their pages, while her maintenance crew sees different ones.

The Softr connector for Claude covers each step on the application side. Claude can generate an app on top of her data, then add and arrange pages and blocks, which are the pieces a page is built from. It can configure sign-up and login. It can set user groups and page permissions, so a tenant group and a crew group get access to different pages. And it can manage app users. She describes who should see what, and Claude applies those settings in her Softr workspace.